**Once my user is in the meeting through Zoom's Client View, how do I find out who's there and who the current user is?**

Make those calls after `ZoomMtg.join()` succeeds. In Client View, the full-page interface of the Zoom Meeting SDK for Web, the partner-built Zoom plugin's example runs two post-join operations inside join's `success` callback: `ZoomMtg.getAttendeeslist({})` for the attendee list and `ZoomMtg.getCurrentUser()` for the current user.

```javascript
success: (res) => {
  console.log('Joined meeting');
  ZoomMtg.getAttendeeslist({});
  ZoomMtg.getCurrentUser({
    success: (res) => console.log('Current user:', res.result.currentUser)
  });
},
```

`getCurrentUser()` takes its own `success` callback, and the user is available there at `res.result.currentUser`. Watch the spelling of `getAttendeeslist`, where "list" begins with a lowercase letter.